A staff engineer has been put in charge of the first group to try Claude Code, Anthropic's agentic coding tool, at his company. His colleagues have access and free time but keep asking what they should actually work on.

Anthropic's article "How to scale agentic coding across your engineering organization" lists practical pilot activities that he can assign:

- Creating custom slash commands for common tasks like database migrations or feature scaffolding
- Building CLAUDE.md files that capture coding standards and project-specific context
- Identifying repetitive workflows worth automating, such as boilerplate generation, test creation and dependency updates
- Setting up a dedicated channel for troubleshooting and knowledge sharing
- Developing wrapper scripts for third-party tool authentication

The article says the pilot phase should surface both opportunities and challenges before access expands more broadly, and it asks the group to document what works and what doesn't.